**Two kinds of failure in the Claude API code execution tool**

When Claude runs a shell command through the code execution tool, the outcome arrives in a `bash_code_execution_tool_result` block. That block can report trouble in two ways, and the `type` of its `content` tells them apart.

In the first case the command ran and failed. The content is an ordinary `bash_code_execution_result` with a non-zero `return_code` (0 indicates success), and the error messages are in `stderr`. The same object has `stdout` for the output of successful execution, and a `content` list with one `file_id` entry, usable with the Files API, for each file left in `$OUTPUT_DIR`.

In the second case the tool itself returned an error. The content then has the type `bash_code_execution_tool_result_error` and an `error_code`. This Python function classifies a block that has been parsed from JSON:

```python
def classify(block):
    content = block["content"]
    if content["type"] == "bash_code_execution_tool_result_error":
        return "tool error: " + content["error_code"]
    if content["return_code"] != 0:
        return "command failed: " + content["stderr"]
    return "ok"
```

Four error codes are shared by both sub-tools, bash and the text editor:

- `unavailable`: the tool is temporarily unavailable.
- `too_many_requests`: tool usage went over the rate limit.
- `invalid_tool_input`: the tool received invalid parameters.
- `execution_time_exceeded`: the call ran longer than the maximum execution time.

A further time limit applies with programmatic tool calling, which `code_execution_20260120` added and which isn't available on Claude Haiku 4.5. There, each REPL cell also has a 90-second wall-clock limit.